Information from outside its own trial has led a biotech company to conclude that its experimental drug carries a potential serious risk and that the finding qualifies for reporting. The regulatory affairs specialist needs to know whom to tell and by what date.

The FDA clinical protocol template in Anthropic's clinical-trial-protocol skill quotes the rule, 21 CFR 312.32(c)(1). The sponsor must notify FDA and all participating investigators of potential serious risks in an Investigational New Drug (IND) safety report. The information can come "from clinical trials or any other source", so the outside origin does not matter. Notification is due as soon as possible, and in no case later than 15 calendar days after the sponsor determines that the information qualifies for reporting. She counts calendar days from the date of that determination and addresses the IND safety report to both FDA and every participating investigator.